Once a client has been sent an event ID on a server-sent events (SSE) stream, a Model Context Protocol server using Streamable HTTP is free to drop the connection whenever it chooses, rather than holding it open for a long time. The option is a MAY, not an obligation, and it applies only after the event ID has gone out. SEP-1699, created on 2025-10-22, introduced this at-will disconnect. Protocol changes after its finalization are found in the current MCP specification.